The director of a young nonprofit has linked her team's workspaces and asked Claude to find everything about the organization's voice and style. The searches run, and every one of them comes back with nothing.

She is using the discover-brand skill of Brand Voice, Tribe AI's plugin for Claude Cowork, which searches connected platforms for brand materials. The skill covers this outcome in its error handling. If all searches return empty results, Claude is told to flag the discovery as "low coverage".

Along with the flag, the skill has Claude suggest two ways forward. The user can provide documents manually, or check the platform connections. For the director, that could mean handing over the materials she has herself, or confirming that the workspaces are properly linked. The rule applies when all searches are empty.